`/auto-mode-setup` is a guided setup in Claude Code whose job is to teach auto mode about the user's environment. It draws on two inputs: the user's project, and the user's recent sessions in that project. After reading both, it drafts `autoMode.environment` entries, which describe to the auto mode classifier what the user trusts.

```
/auto-mode-setup
```